**Beta tool runner: thinking blocks in a carried-over conversation**

The beta tool runner in Anthropic's SDKs uses a message thread (beta, Claude Messages API) by default where threads are supported, and a thread can't change `system` or `tools`. When a run's conversation carries over past such a change, for example into a new runner, its earlier `thinking` and `redacted_thinking` blocks become invalid on models such as Claude Opus 5.6 and Claude Sonnet 5.6. The request can then return a 400. Leave every one of those blocks out of the conversation you send, and the model answers without that earlier reasoning.